A solutions engineer at a small consultancy has been asked to prototype something on Zoom and wants working code from Zoom itself, sorted by product, rather than an afternoon of searching GitHub. The partner-built Zoom plugin for Claude, kept in Anthropic's knowledge-work-plugins GitHub repository, carries a curated list for this. It sits at `partner-built/zoom-plugin/skills/general/references/community-repos.md` and is titled "Official Zoom Sample Repositories". Every entry links to a repository under github.com/zoom and comes with a star column and a one-line description. Entries are grouped by product or SDK, with headings that include Zoom Apps SDK, RTMS (Real-Time Media Streams), Team Chat & Chatbots, Cobrowse SDK, and Tooling & Utilities. The engineer can go to the heading that matches the product and open the linked repository from there.